`### Systems` in the Claude for Manufacturing config profile holds one line per category, naming whatever system the plant uses and giving it a state of `live (supported)`, `live (custom)`, `file` or `none`. Only Microsoft 365, Oracle NetSuite, Infor M3 and Autodesk Fusion can be `live (supported)`. Any other system stays `file` until the `custom-connector` skill connects it, after which it is `live (custom)`. An example:

```markdown
### Systems

- **ERP:** Oracle NetSuite - live (supported)
- **CAD:** SolidWorks - file
- **CMMS:** Limble CMMS - file - connector options reviewed 2026-09-08
- **Documents:** Microsoft 365 - live (supported)
```